Kenji is building AI agents for a construction firm. His cost-estimating agent now has too much to do, and he would like to split its work among helpers for materials and labor without teaching the top-level agent about every new helper.

Anthropic's guide "Building Effective AI Agents" says hierarchical multi-agent systems allow exactly this. A subagent, meaning a specialist agent working under a supervisor agent, can have its own subagents. These nested groups are abstracted from the supervisor, which interacts only with the subagent team leader and remains unaware of any further delegation. Kenji can make the estimating agent the leader of a small team. The supervisor keeps calling that one agent, while the materials and labor agents work beneath it out of the supervisor's view.